**Nine Claude models where old reasoning can block a thread restart**

Claude Opus 5.6, Claude Opus 5.5, Claude Sonnet 5.6, Claude Sonnet 5.5, Claude Haiku 5.5, Claude Fable 5.2, Claude Fable 5.1, Claude Mythos 5.2 and Claude Mythos 5.1 treat earlier reasoning as invalid once a conversation's system prompt or tool list changes. History moved into a new message thread (beta) with such a change, by the SDK thread helper or a new tool runner, may therefore be rejected with a 400. The fix has a price: strip out all `thinking` and `redacted_thinking` blocks, and these models answer without the reasoning those blocks held.